Rajan booked a train ticket for his elderly father and keeps reopening the booking to see whether anything has changed. He would rather be told when something moves.

The RailCore plugin for Claude includes a skill named `track-my-trip` for this purpose. It tracks an Indian Railways PNR, the reference for a ticket booking, with RailCore, so that the person receives alerts when the PNR's status, chart or platform changes. Rajan can ask Claude to watch or follow his father's PNR. The same skill handles the upkeep afterwards: it can list the trips that Rajan currently tracks, and it can stop tracking one, which he might want once the journey is over. Those three actions, starting to track, listing and stopping, are what `track-my-trip` covers.